Phase 4 and Phase 5 close the five-phase agent playbook of Anthropic's forward deployed engineering (FDE) team. Phase 4, Go live, is where the go/no-go decision is made based on the evidence and go-live sign-off is finalized. Phase 5, Sustain, covers rolling the agent out, reducing human review as the agent earns trust, and naming an owner who keeps measuring it.